**Checking an upload folder before sending files to Claude**

A folder of user uploads may mix many file formats, and a script can filter it before calling the Messages API. Four image formats are supported for Claude's vision input: WebP, GIF, PNG, and JPEG. Their media type strings are `image/webp`, `image/gif`, `image/png`, and `image/jpeg`. A Python lookup can map each extension to the string that a `base64` image source expects as `media_type`:

```python
media_types = {
    ".webp": "image/webp",
    ".gif": "image/gif",
    ".png": "image/png",
    ".jpg": "image/jpeg",
}
```